Months ago, Dele got tired of approving commands and added two permission rules to Claude Code: `Bash(*)` to allow every shell command, and `Bash(npm test)` for his web app's test suite. Now that he lets Claude work unattended, his tests run at once while some other commands get blocked.

Auto mode explains the difference. In this Claude Code mode, a classifier reviews tool calls and blocks what it judges irreversible, destructive, or aimed outside the environment. Claude Code drops broad allow rules such as `Bash(*)` in auto mode, so the catch-all approves nothing.

Narrow Bash and PowerShell allow rules such as `Bash(npm test)` stay in effect by default. Claude Code resolves them before the classifier runs, unless the command carries per-command allowed domains. A narrow rule can therefore pass a destructive argument unseen. Setting `autoMode.classifyAllShell` to `true` suspends those rules while auto mode is active.